"Building with the Claude API" is a course on Claude Academy, Anthropic's learning site at academy.claude.com. Its outline runs through ten parts in this order: Accessing Claude with the API, Prompt evaluation, Prompt engineering techniques, Tool use with Claude, RAG and Agentic Search, Features of Claude, Model Context Protocol, Anthropic apps - Claude Code and computer use, Agents and workflows, and Final assessment. RAG stands for Retrieval Augmented Generation.